**I only have someone's email address, and our HR export capitalizes things inconsistently. Do I have to pull the whole Claude Enterprise member list and normalize addresses myself?**

No, the Claude Enterprise Admin API can do the lookup. Filter `GET /v1/organizations/users` by `email` and you get the matching member. Capitalization doesn't matter, because the match is case-insensitive. It also tolerates common variants of the same address: `jane+hiring@example.com` matches `jane@example.com`, for instance.

In the Python SDK, using an Enterprise Admin API key with the `read:members` scope:

```python
client = anthropic.Anthropic()

users = client.organization.users.list(email="jane@example.com")

for user in users:
    print(f"{user.id}: {user.email} ({user.role})")
```

The call is still the list operation, so you loop over the results to read the member's ID and role.